After a math tutoring app applies Claude's fix to `primes.py`, its developer wonders what the next request should contain. With the text editor tool, the follow-up Messages API call passes the same `tools` list again. Its `messages` hold the earlier messages, then the assistant turn with its text and `tool_use` (edit request) blocks, then a user turn with the `tool_result` (the outcome). This Python SDK call uses `text_editor_20250728`, the type for Claude 4 and later models:

```python
response = client.messages.create(
    model="claude-opus-5-6",
    max_tokens=1024,
    tools=[{"type": "text_editor_20250728", "name": "str_replace_based_edit_tool"}],
    messages=[
        # Previous messages...
        {"role": "assistant", "content": [
            {"type": "text", "text": "The for loop is missing a colon."},
            {"type": "tool_use", "id": "toolu_01PqRsTuVwXyZAbCdEfGh",
             "name": "str_replace_based_edit_tool",
             "input": {"command": "str_replace", "path": "primes.py",
                       "old_str": "    for num in range(2, limit + 1)",
                       "new_str": "    for num in range(2, limit + 1):"}},
        ]},
        {"role": "user", "content": [
            {"type": "tool_result", "tool_use_id": "toolu_01PqRsTuVwXyZAbCdEfGh",
             "content": "Successfully replaced text at exactly one location."},
        ]},
    ],
)
```

The variable `client` is an `anthropic.Anthropic()` instance.